`ble_bridge.cpp`, `data.h` and `xfer.h` are files in the `src/` folder of the claude-desktop-buddy firmware, which runs Anthropic's example desk pet and connects it to the Claude desktop apps over BLE (Bluetooth Low Energy). `ble_bridge.cpp` implements the Nordic UART service with line-buffered TX/RX (transmit and receive). `data.h` handles the wire protocol and JSON parsing. `xfer.h` is the folder push receiver.

```
src/
  ble_bridge.cpp — Nordic UART service, line-buffered TX/RX
  data.h         — wire protocol, JSON parse
  xfer.h         — folder push receiver
```